**Q: I only want the `/dcf` and `/comps` commands from anthropics/financial-services. I assume I have to install one of the full agents to get them?**

You don't. The `anthropics/financial-services` repository (Claude for Financial Services) has two kinds of components. One kind is the named, end-to-end workflow agents, such as the Pitch Agent, Market Researcher and GL Reconciler. Each ships both as a Claude Cowork plugin and as a Claude Managed Agent template deployed via `/v1/agents`. The other kind is the vertical plugins, which bundle the underlying skills, slash commands and data connectors by financial-services vertical. Vertical plugins install on their own, so you can have `/comps`, `/dcf`, `/earnings` and the connectors without a full agent.